**breakdown-to-next-report: chain position and metrics**

The breakdown-to-next-report skill is Chain 4 of the Claude for Manufacturing plugin. Its two members run in this order:

```
breakdown-diagnosis → daily-production-report
```

Each member owns one of the chain's metrics. MTTR (mean time to repair) is owned by `breakdown-diagnosis`. Downtime cost visibility is owned by `daily-production-report`, which prices downtime against the configured cost-per-hour on every run.